Three areas of early Model Context Protocol (MCP) work each have their own Experimental repository. Validating or transforming a tool call or resource read by intercepting it is explored in `experimental-ext-interceptors`. Offering a client a choice among several variants of one server is the subject of `experimental-ext-variants`. Annotating tools with action metadata and trust information is drafted in `experimental-ext-tool-annotations`. The `experimental-ext-` prefix marks everything inside as Experimental, the stage at which any change can happen at any time.